**Q: Does the TRES Finance plugin's cost basis skill do anything beyond letting me pick FIFO or LIFO?**

Considerably more. `tres-cost-basis`, part of the TRES Finance plugin for Claude Code, manages cost basis end-to-end through the TRES MCP, the connector bundled with the plugin. Choosing the strategy is one piece, and the options include FIFO, LIFO, AVG and others. The skill can also trigger a recalculation and show per-asset results. It covers financial issues, fixes for missing fiat values, reevaluations/impairments and spec-ID rules, and it handles cost basis report exports. When a user explicitly asks for full onboarding of a new entity, the `tres-onboarding` skill uses `tres-cost-basis` for its cost basis step.